Hookify offers three ways to create a rule. The first is the `/hookify` command with an explicit instruction, which analyzes the request and creates the appropriate rule file:

```
/hookify Don't use console.log in production files
```

The second is writing a file such as `.claude/hookify.my-rule.local.md` by hand. The third is running `/hookify` with no arguments, in which case the plugin analyzes the recent conversation to find behaviors the user wants to prevent.